Regex patterns and BM25 queries are the two kinds of search input handled by the Claude API tool search tool, which Claude uses to discover tool definitions on demand. Each kind has its own maximum length: 200 characters for a regex pattern and 500 characters for a BM25 query. A regex pattern over 200 characters counts as invalid search input and produces the `invalid_tool_input` error code within a 200 response.